# Cancelling a tool call in the MCP Inspector: era and transport

The MCP Inspector, a debugging tool for Model Context Protocol servers, classifies every connection by protocol era. A legacy connection follows the protocol as it stood before the 2026-07-28 revision, and a modern connection follows that revision. The era is a per-server setting, independent of the transport, and the two together decide what the Inspector does when an in-flight tool call is cancelled.

On a legacy connection, cancellation is a message. The Inspector sends the server a `notifications/cancelled` notification.

Modern Streamable HTTP works differently. The request being cancelled has its own SSE (Server-Sent Events) response stream, and the Inspector closes that stream. The closure is the cancellation signal that the 2026-07-28 revision uses, and it takes the place of `notifications/cancelled`.

The stdio transport is the exception to the modern rule. A tool call cancelled over stdio still produces `notifications/cancelled`, whether the connection is legacy or modern. The stream-closing signal belongs only to modern Streamable HTTP.

| Era | Transport | Cancellation signal |
| - | - | - |
| Legacy | Streamable HTTP | `notifications/cancelled` |
| Legacy | stdio | `notifications/cancelled` |
| Modern | Streamable HTTP | Close the request's own SSE response stream |
| Modern | stdio | `notifications/cancelled` |

Ending a whole connection is a separate action from cancelling one call. A modern connection is sessionless and per-request, so the client SDK holds no session id and sends the server no HTTP `DELETE` when it disconnects. The disconnect happens entirely on the client side.